**Q: Our C# service sets `BudgetTokens` for extended thinking. Newer Claude models will just ignore it if they don't need it, right?**

No. Claude 4.7 and later models return a 400 error when a request includes that parameter, so the call fails. `BudgetTokens` is how the C# and Go SDKs spell the extended thinking parameter `budget_tokens`. In the Java and PHP SDKs the name is `budgetTokens`. Whichever spelling your language uses, the result on Claude 4.7 and later is the same error.

Take the parameter out before you point the service at one of those models. The replacement applies to Claude 4.6 and later models: move from extended thinking to adaptive thinking, and set thinking depth with effort.